A `dict` field in the Claude Python SDK, or a `z.record()` field in the Claude TypeScript SDK, lists no keys. For structured outputs, the SDK sends either one as an object whose `properties` is empty, and Claude can fill such an object only with `{}`. When the keys are known, replace the field with a nested Pydantic model in Python or a `z.object()` in TypeScript.